**I assumed the MCP SDK parses the request for me. Do I still need body-parsing middleware on my Express `/mcp` route for lazy auth?**

You do. In lazy authentication for Claude connectors, a gate in your HTTP handler decides whether a request calls a protected tool and answers `401` before the MCP SDK runs. That gate reads `req.body`, so the JSON has to be parsed already. Mount `express.json()` on `/mcp` ahead of the handler, and reject any request it didn't parse. Anthropic's TypeScript example server does that at the top of its `POST /mcp` handler with a `415` status:

```ts
if (req.body === undefined) {
  res.sendStatus(415);
  return;
}
```

Token extraction and the protected-tool check follow only after this guard passes.